**An admin's notebook: reading up before touching anything**

*09:00.* My task is Enterprise Frontier Safeguards (EFS) for our Claude Platform on AWS organization. It's a beta, offered under our agreement with Anthropic, such as the Internal use only terms, the Commercial Terms of Service (https://www.anthropic.com/legal/commercial-terms) and the Service Specific Terms (https://www.anthropic.com/legal/service-specific-terms).

*09:15.* Configuration lives in the Claude Console, and the way in is through the AWS Console. On the **Claude Platform on AWS** service page I select **Admin** and click **Sign in**, which gets me the Admin role. I need to do this ahead of clicking any Claude Console link, because links land in the Anthropic organization my browser is signed in to at that moment.

*09:30.* The work has three parts. Storage buckets and encryption keys get added as cloud resources. EFS gets turned on for a workspace. The setup gets checked.

*09:45.* Two decisions need sign-off before I start, since neither can be undone:

- The workspace's **AWS region** is fixed once set.
- A customer-managed key stays attached permanently.

*10:00.* On the key: of the three planning steps (getting access for the organization, using customer-owned storage, attaching a customer-managed key), it's the one we may skip. Attaching it switches off some features. It can also turn on Access Transparency, the record of Anthropic personnel access to covered data, with no way to turn that off again.

*10:15.* I've sent both decisions to the team and will create the workspace once the region is agreed.